Split-pane agent teammates in Claude Code check, as of version 2.1.323, that requests come from their team lead. The changelog names two consequences. A teammate that outlives its lead has its asks refused. Plan approvals must also be sent again after either of these commands:

```
/clear
/resume
```